**My plugin's language server keeps getting cut off and burning through restarts, but the process isn't actually crashing. What's going on?**

Claude Code may be disconnecting it on purpose. It drops an LSP server from a plugin in three cases: message headers exceed 64 KiB, a message body exceeds 32 MiB, or the server writes something to stdout that isn't a protocol message, such as a log line.

Each such disconnect is counted as a crash for the server's `restartOnCrash` and `maxRestarts` settings, which govern whether and how often it is restarted. To find out which case you hit, run `claude --debug`, and Claude Code writes an error naming the cause to the debug log. If logging is to blame, move it to stderr.